A workload can authenticate to the Claude API through Workload Identity Federation while passing nothing to the Anthropic SDK constructor, provided its environment supplies a federation rule, an organization and a JWT from the identity provider. If one of the three is missing, this environment-variable path stays inactive. A workspace in `ANTHROPIC_WORKSPACE_ID` is read when present, yet it plays no part in turning the path on. The rule comes from `ANTHROPIC_FEDERATION_RULE_ID`. The organization's UUID, found on the Claude Console's Organization page, comes from `ANTHROPIC_ORGANIZATION_ID`. The JWT comes from `ANTHROPIC_IDENTITY_TOKEN` or `ANTHROPIC_IDENTITY_TOKEN_FILE`.